**Red team may want Cyber Verification Program access someday**

*If linking our employee organization for EFS turns out to clash with that program, we just unlink, apply, and relink?*

There is no unlinking. For Enterprise Frontier Safeguards (EFS, in beta), the link between your internal organization, which holds staff use of Claude, and the organization carrying your customers' traffic can't be undone. That is true whether you created the internal organization or linked an existing one.

Linking can also rule out some access levels of the Cyber Verification Program (https://support.claude.com/en/articles/14604842). If your company plans to apply for one of them, put the question to your Anthropic account team first, while the organizations are still separate.